**The `review-responses/*` prefix**

`review-responses/*` appears in two statements of the review role's policy in the Amazon S3 Terraform setup file for Enterprise Frontier Safeguards (EFS), published for review only. `ReviewReadsCasesAndResponses` allows `s3:GetObject` there, and `ReviewListsCasesAndResponses` allows `s3:ListBucket`. Both apply to any source identity (`aws:SourceIdentity`) other than `anthropic-efs-review-removal`. Writing, deleting and version listing under this prefix are missing from the review policy.

```hcl
Sid      = "ReviewReadsCasesAndResponses"
Action   = "s3:GetObject"
Resource = ["${local.bucket_arn}/review-cases/*", "${local.bucket_arn}/review-responses/*"]
```